**Q: PyJWT version of verifying a Claude Code self-hosted session token?**

Use PyJWT's built-in JWKS client, `PyJWKClient`, pointed at Anthropic's public key set. This applies to the `CLAUDE_CODE_SESSION_ACCESS_TOKEN` that sessions receive in Claude Code self-hosted environments, a public beta on Team and Enterprise plans. Refuse any value lacking the `sk-ant-cc-` prefix and remove the prefix. Fetch the signing key, decode with issuer `ccr` and your `ccpool_...` environment ID as the audience, then require the `session_worker` role.

```python
import jwt
from jwt import PyJWKClient

PREFIX = "sk-ant-cc-"
EXPECTED_POOL_ID = "ccpool_..."
jwks = PyJWKClient("https://api.anthropic.com/v1/code/.well-known/jwks.json")


def verify_session_token(raw: str) -> dict:
    if not raw.startswith(PREFIX):
        raise ValueError("not a self-hosted runner session token")
    token = raw.removeprefix(PREFIX)

    signing_key = jwks.get_signing_key_from_jwt(token)
    payload = jwt.decode(
        token,
        signing_key.key,
        algorithms=["ES256", "ES384", "ES512"],
        issuer="ccr",
        audience=EXPECTED_POOL_ID,
    )

    if payload.get("ccr:role") != "session_worker":
        raise ValueError("token is not a session_worker token")
    return payload
```

Tokens from sessions behind a self-hosted Agent Proxy work only through the proxy by default and can't be verified by your services. Register the runner directly if you need verification.